A developer working on a spreadsheet-cleanup tool wrote a "replay" feature. It records the message content from one agent session and posts it into a new one. Most replays work, but some fail with a 400, and each failing payload includes this content:

```json
[{"type": "redacted"}]
```

In Claude Managed Agents (beta), that block is what a client sees when a redacted advisor gives advice. An advisor is a model that the session's primary thread consults mid-turn; Claude Opus 5.6 is a redacted one, so the agent reads the advice server-side and the client gets this placeholder. The block travels in one direction. Clients cannot send `redacted` blocks themselves, and an event containing one is rejected with a 400.

The fix is to filter out every block whose `type` is `redacted` before building the events that the client sends to a session.